Six orchestrated setups fell into two clear clusters on Anthropic's internal defect-search benchmark, run on Claude Managed Agents. One cluster scored mean F1 0.677 to 0.716 and cost $47 to $88 USD per run. The other scored 0.825 to 0.833 and cost $139 to $172 USD. All three lead models (Claude Opus 5.5, Claude Fable 5.1, and Claude Fable 5.2, each at `high` effort) appeared in both clusters. The dividing line was the subagent model: Claude Haiku 5.5 in the cheaper group and Claude Sonnet 5.5 in the higher-scoring one.